A real estate listings company is automating its Claude setup as a multi-stage pipeline. Stage one registers an Amazon S3 bucket with Anthropic, and the developer must decide what to save for the following stages.

The value to keep is `id`, which begins with `estrg_`. Registering a bucket through the Admin API for customer-owned storage (Enterprise Frontier Safeguards, beta) returns an External Storage object, Anthropic's record of the bucket. A new registration looks like this:

```json
{
  "type": "external_storage",
  "id": "estrg_01SDCCSbTxrXDpWc1phhtcfK",
  "display_name": "Claude retention",
  "provider_config": {
    "type": "aws",
    "account_id": "111122223333",
    "bucket_name": "acme-claude-retention",
    "region": "us-east-1"
  },
  "status": {
    "type": "pending_configuration"
  },
  "setup_template_version": null,
  "created_at": "2026-10-08T17:00:00Z",
  "updated_at": "2026-10-08T17:00:00Z"
}
```

In this example the status type is `pending_configuration` and `setup_template_version` is `null`. The object also carries the display name, the bucket details and two timestamps.